**Batching in Document Review**

Redlining means recording edits to a Word document as tracked changes. The docx skill in the resume-generator demo, part of the anthropics/claude-agent-sdk-demos repository, gives Claude a six-step procedure for it: obtain a markdown representation, identify and group the changes, read the documentation and unpack the file, implement the changes in batches, pack the document, and carry out a final verification. Batches are planned in the second step and executed in the fourth.

A batch is a set of 3-10 related changes carried out together in a single script. According to the skill, this arrangement makes debugging easier because an error is simpler to isolate in a smaller batch. It also lets the work advance incrementally while staying efficient.

What counts as related depends on the grouping scheme chosen. Grouping by document section produces batches such as "Definitions" or "Termination clause". Grouping by change type produces "Date changes", "Party name updates" or "Legal term replacements". Grouping by proximity proceeds sequentially, as in "Changes on pages 1-3" or "Changes in first half of document". Ordering by complexity begins with simple text replacements and leaves complex structural changes for later.

The editing scripts operate on the unpacked directory of XML files, so the work still has to be returned to Word format. Packing takes place after all batches are complete. One command converts the directory named `unpacked` into the reviewed .docx file that final verification then examines:

```bash
python ooxml/scripts/pack.py unpacked reviewed-document.docx
```